**What's inside a `user.message` event on Bedrock?**

*First time reading session history from Managed Agents on Amazon Bedrock. What fields does a user's message have, and can I tell who sent it?*

A `user.message` event from the beta List Events endpoint represents a user message in the session's conversation. Its fields:

- `type` is `"user.message"`.
- `id` uniquely identifies the event and begins with `sevt_`.
- `content` is an array of blocks, each of which can be a text, image, document or redacted block.
- `sent_by` identifies the caller that sent the event.
- `processed_at` is optional and is omitted while the event is queued.

So you can tell who sent it when a sender was recorded. If none was, `sent_by` is null, and your code needs to allow for that.